At an architecture practice, the IT contractor Dele keeps the AWS files meant for Claude apart from everyone's ordinary AWS setup, in a folder called `claude-aws` inside each user's home folder. So far he has been copying them into the usual AWS location by hand to get Claude Desktop on 3P to find them.

The copying is unnecessary. The managed-configuration key `inferenceBedrockAwsDir`, named "AWS config directory" in the app, sets the folder that holds the AWS config/credentials files. It is a string and has been available since version 1.2581.0. When no bearer token is set, it defaults to `~/.aws`.

Dele points the key at the `claude-aws` folder. A value placed in an MDM profile or the local configuration file needs no approval, whereas one delivered by a bootstrap server waits for the user's approval by default.